**`permission_policy` on a Managed Agents custom tool**

`permission_policy` set to `{"type": "auto"}` on a custom tool makes the server check each call to that tool in Claude Managed Agents (beta). Your application executes custom tools, so your code should run only the calls that are allowed. The field is `permissionPolicy` in the Java and PHP SDKs and `PermissionPolicy` in the C# and Go SDKs. As a JSON field on the tool definition, it reads:

```json
"permission_policy": {"type": "auto"}
```